A contributor edits the file describing the Slack app, then clicks the one-click link in the README and gets the old definition. In the Daily brief quickstart (`managed-agents/daily-brief` in anthropics/claude-quickstarts), this follows from how the link is built. The "Create the Slack app" link in README.md is `slack/manifest.yaml` in URL-encoded form, so it carries a copy of the manifest from when the link was last generated.

The project's convention is to regenerate the link after editing the manifest. A one-liner for this sits in the HTML comment directly above the link in README.md; it uses `jq` and builds a URL beginning with `https://api.slack.com/apps?new_app=1&manifest_yaml=`. She runs that command and pastes its output in as the new link, so that the README and the manifest match again.